**Styling rules in `k12-check-for-understanding`**

The `k12-check-for-understanding` skill from Anthropic's anthropics/k12-teacher-skills repository requires its student and teacher HTML files to render standalone. Styles sit inline in a `<style>` block, with no external CSS, fonts or scripts. A base block shared by both files sets a Georgia serif font:

```css
body{font-family:Georgia,serif;margin:40px auto;padding:0 24px;color:#1a1a1a}
```

The student file adds a 700px maximum width, a name line, response lines and print styles. The teacher file adds an 800px maximum width, a meta grid, table rules and colored callouts.